**Multiple values in the `tags` filter on Claude's cost endpoint: AND or OR? And how do I find untagged usage?**

It depends on the key. On the Claude API's beta `GET /v1/organizations/analytics/cost`, values for one key combine with OR, while different keys combine with AND. An empty value matches usage with no value for that key. This fragment returns usage whose claude.ai Project `cost_code` tag is CC4410 or missing:

```
tags[claude_project][cost_code][]=CC4410&tags[claude_project][cost_code][]=
```

One request may hold at most 20 values across all keys. The filter appears in the URL and so can reach request logs, and it gets a 400 for a parent organization's key or where the organization can't use these tags. Send `anthropic-beta: analytics-usage-cost-2026-08-24` with a `read:analytics` or Admin API key; organizations with HIPAA readiness enabled are excluded.